Shadow AI, meaning AI that employees use outside official channels, is not a bad metric in the opinion of Joe Tustin, Cyera's Principal Technologist for Applied AI. Speaking in a Claude customer Q&A, he said, "It shows you have innovative employees who see the possibilities in front of them." His recommendation for companies that are worried about it was to create a sandbox environment to test in.